Create Plugin Version (`POST /v1/organizations/plugins/{plugin_id}/versions`) in the Claude Plugins API can return general HTTP errors and six specific codes, each found in `error.details.error_code` of the response body:

- `cmek_key_disabled` (HTTP 400)
- `cmek_key_network_blocked` (HTTP 400)
- `unsupported_charset` (HTTP 400)
- `sandbox_egress_restricted` (HTTP 403)
- `skill_name_taken` (HTTP 409)
- `registration_pending` (HTTP 503)

The endpoint is open to Claude Enterprise organizations only, and closed to Claude Console organizations and organizations with HIPAA readiness enabled.